Aisha leads a mobile team and wants a weekly chart of how often developers turn down actions that Claude Code proposes. She filters her OpenTelemetry `claude_code.tool_result` events for rejections and gets zero rows every week.

The empty result is expected. Claude Code emits `claude_code.tool_result` only after a tool has actually run, so its `decision_type` is always `"accept"`, and a rejected call leaves no tool result at all. The `decision_source` attribute on this event says where the permission came from and takes one of four values: `"config"`, `"hook"`, `"user_permanent"` or `"user_temporary"`. The reject-only sources `"user_abort"` and `"user_reject"` never show up here.

Aisha can use tool results to see how approved calls were authorized. For rejections, she needs Claude Code's tool decision event.